**Claude apps gateway: keeping some users' idle sessions**

A Claude apps gateway keeps some users' idle sessions in Claude Desktop on third-party (3P) through the `desktop` block of a policy. In a policy that matches only those users, set `chatSessionRetentionDays`, `coworkSessionRetentionDays`, and `codeSessionRetentionDays` to `3650`, the longest period. On the gateway, use `coworkSessionRetentionDays`, the earlier name of `taskSessionRetentionDays`. Put the policy before every other policy that matches those users. If it leaves one of the keys out, the users can get a shorter period for that key from a policy listed after it, such as the catch-all policy.